# Timeline of a Zoom WebSocket session in Node.js

The Node.js example in the `setup-zoom-websockets` skill, from the partner-built Zoom plugin for Claude in Anthropic's knowledge-work-plugins repository, handles four socket events. This page follows them through one session.

**Before connecting.** The client uses `axios` to request an access token. It then creates a socket with the `ws` package, using a URL of the form `wss://ws.zoom.us/ws?subscriptionId=${SUBSCRIPTION_ID}&access_token=${accessToken}`.

**On `open`.** The handler logs that the connection is established.

```javascript
ws.on('open', () => {
  console.log('WebSocket connection established');
});
```

**On `message`.** Each message goes through `JSON.parse`, and the code switches on `event.event`. The parsed value matches Zoom's webhook format, with `event`, `event_ts` and a `payload` made up of `account_id` and `object`.

```javascript
ws.on('message', (data) => {
  const event = JSON.parse(data);
  console.log('Event received:', event.event);
});
```

The example's `switch`, omitted above, has cases for `meeting.started`, `meeting.ended` and `meeting.participant_joined`. The skill's list of common events also goes beyond the `meeting.` names. `recording.completed` signals that a cloud recording is ready, `user.created` that a new user was added, and `user.updated` that user details changed.

**On `error`.** The handler writes the error to the console.

```javascript
ws.on('error', (error) => {
  console.error('WebSocket error:', error);
});
```

**On `close`.** The handler receives a code and a reason and logs both. A comment marks this as the spot for reconnection logic, which the quick start handler itself leaves unimplemented.

```javascript
ws.on('close', (code, reason) => {
  console.log(`Connection closed: ${code} - ${reason}`);
  // Implement reconnection logic
});
```